`TokenGenerator(region="us-west-2").get_token()` returns a short-term API key, a time-limited token made from your AWS credentials, for Claude Platform on AWS. In Python, the result is passed to the beta `AnthropicAWS` client through `api_key`, exactly as a key generated in the AWS Console would be.

```python
from token_generator_for_aws_external_anthropic import TokenGenerator
from anthropic import AnthropicAWS

token = TokenGenerator(region="us-west-2").get_token()

client = AnthropicAWS(api_key=token, aws_region="us-west-2")
```

The client does not refresh the token, so build a new client with a new token after expiry.